**Two shapes for project attachments in the Compliance API**

A project's attachments can be files or documents, and Anthropic's Compliance API describes the response for listing them with two possible shapes: `ProjectFile` and `ProjectDoc`. Code that reads results from `GET /v1/compliance/apps/projects/{project_id}/attachments`, where `project_id` identifies the project, can meet either one. The type that covers both alternatives is named `AttachmentListResponse`.

```
AttachmentListResponse = ProjectFile or ProjectDoc
```